**`USE_BUILTIN_RIPGREP` in Claude Code**

`USE_BUILTIN_RIPGREP` is the opt-out switch that came with a default change in Claude Code 1.0.84, released August 18, 2025. From that version, Claude Code used its built-in copy of ripgrep, the search tool, by default. Setting the variable to `0` opted out of that behavior:

```
USE_BUILTIN_RIPGREP=0
```